Vibe AI, a Claude marketplace plugin for Vibe Bot and Vibe Dot meetings, provides ten tools. Four begin with get: `get_meeting`, `get_meeting_outline`, `get_memo` and `get_summary`. Three begin with list: `list_meetings`, `list_memos` and `list_summaries`. The remaining three begin with search: `search_meeting_transcript`, `search_meetings` and `search_memos`.